Sign-in for the console of a self-hosted Claude Managed Agents server, the webpage for creating agents and running sessions, is a one-time job for an administrator. It has three steps:

1. Set up single sign-on, including the terminal login that lets developers log in from a terminal.
2. Serve the console over HTTPS.
3. Add the console's address to the application registered in the identity provider.

For a trial on one machine, the release's mock sign-in provider can be used instead.